# What Survives a Cleanup in Claude Managed Agents

Deleting or archiving one resource in Claude Managed Agents affects others in specific ways. The cases below describe what happens after each action.

**Deleting a session.** A session is a single running agent instance. The files it produced are scoped to it and are deleted along with it. Files you uploaded are unaffected, because they are independent resources that can be deleted separately at any time.

**Letting time pass.** Sandbox state is retained for 30 days, measured from when the sandbox was created.

**Archiving or deleting an agent that a deployment uses.** A scheduled deployment starts sessions on a cron schedule. When its agent is archived or deleted, the deployment archives automatically, and archiving is terminal for a deployment.

**Archiving a subagent, an environment or a needed vault.** The result is recoverable. The deployment's next run is recorded as failed and the deployment pauses itself, leaving room to repair the configuration and resume.

**Pausing a deployment by hand.** Future triggers stop and `paused_reason` is set, but sessions in progress keep running. An immediate manual run through `POST /v1/deployments/:id/run` is still accepted. Occurrences missed during the pause are not backfilled, and unpausing starts again from the next one.

| Action | Effect |
|---|---|
| Delete session | Outputs deleted, uploads kept |
| Archive or delete agent | Deployment auto-archives |
| Archive subagent, environment or vault | Next run fails, deployment auto-pauses |
| Pause deployment | Triggers suppressed, running sessions continue |